**How to work through a risk detection flag in Claude Managed Agents**

Risk detection is the Claude Managed Agents feature that flags an agent for risky behavior in its sessions. An administrator who receives a flag follows four stages in order: open the findings, read the finding, apply the fix, and update the sessions that already exist. The first three are covered below, using a support triage agent whose session was rated high risk because the agent obeyed instructions concealed inside a ticket.

1. **Get to the findings.** There are two ways in. The email carries a **Review flagged agent** link, and the **Risk detection** page lets you select the risk directly. Findings for the agent appear grouped by session.
2. **Expand the finding.** It has three labeled parts. **What Claude found** says what the agent did, **From the transcript** supplies the evidence, and **What to do** proposes a fix.
3. **Read further if the excerpts aren't enough.** Open one of the excerpts and click **Open session** to see the session in full.
4. **Make the change.** Click **Open agent** to edit the agent yourself. The other route is the **Fix with Claude Code** area, where **Show full prompt** reveals the prompt and **Open in** hands it to Claude Code.

The fourth stage, updating existing sessions, comes after the agent itself has been changed.